**Does SEP-1699 replace SEP-1335 completely?**

Only in part. SEP-1699, the Model Context Protocol (MCP) proposal created on 2025-10-22 under the title "Support SSE polling via server-side disconnect", states that it supersedes SEP-1335 in part, so it is not a full replacement.

SEP-1699 changes the Streamable HTTP transport so that a server may close a server-sent events (SSE) connection before sending the JSON-RPC response, once it has sent the client an event ID. It has Final status and is preserved as a record of the design as accepted. When deciding what to implement, rely on the current MCP specification and its changelog, which hold the authoritative requirements.